An operator watches a session resume and sees a pod from before the resume still shutting down. He wonders whether the new work could be assigned to that old pod.

`cma-dispatcher` (anthropics/anthropic-cli), which gives each CMA session a sandbox pod through Kubernetes Agent Sandbox, checks several things before it records a work item. On the claim path (`sandbox_claim`) it waits for the claim's Sandbox to be Ready. On either path it waits for the pod to be Running, and the pod must meet four conditions:

- named by the Sandbox's `agents.x-k8s.io/pod-name` annotation, or named after the Sandbox
- controlled by the Sandbox
- created no earlier than the Sandbox's last resume
- not terminating

The old pod fails the last two. When a qualifying pod is Running, the work item is recorded keyed by that pod's UID.